**We resume long runs two ways, after `pause_turn` and with resumption tokens. Is the advisor's call budget treated the same in both?**

No, the two paths count differently. On the advisor tool (Messages API, beta), `max_uses` normally limits advisor calls across a whole turn, and a turn can span several requests. A request that resumes after `pause_turn`, or whose last message holds only `tool_result` blocks, continues the same turn. Calls made by the executor model in the earlier requests still count, so the tally doesn't reset.

A resumption token, part of Resumable Messages (also in beta), changes the scope: `max_uses` then applies to each request separately. With `max_uses` set to 3, a turn resumed that way can make more than three advisor calls in total.